**People on my team keep mentioning "extensions" in incident.io. What are they, and can Claude help me with them?**

In incident.io, extensions are the means of giving incident.io's agents an organisation's own knowledge and tools. They come in two forms: plugins of skills, and connectors. The connectors can be MCP servers or HTTP APIs. Claude can help through the incident.io plugin, which includes a skill named `extensions`. That skill does three jobs: it sets extensions up, explains them and troubleshoots them. A newcomer could use it to understand what a connector is for, and someone with a connector that misbehaves could use it to troubleshoot the problem.